**Q: All I want is for Claude's words to print in my terminal as they come in. Do I really have to pick apart every stream event myself? I'm using Python with Claude on Vertex AI.**

You don't. The Python SDK has a simplified streaming interface that extracts just the text content, so no manual event parsing is needed. Open the stream with `client.messages.stream(...)` in a `with` block and iterate over `stream.text_stream`:

```python
with client.messages.stream(
    model=model,
    max_tokens=1000,
    messages=messages
) as stream:
    for text in stream.text_stream:
        print(text, end="")
```

In this code, `client` is your SDK client, `model` is the model name and `messages` is the conversation list. Each `text` value is a chunk of Claude's reply, and `end=""` prints the chunks one after another without added line breaks.